Searching a research preview install of Claude Enterprise MCP tunnels for a tunnel client image turns up nothing when that install uses Helm chart 2. The absence is expected, because chart 2 has no such image. An inventory of a tunnel on the current release looks different and lists two images: one for the proxy, named `tunnel-gateway`, and one for the tunnel client, named `tunnel-client`.